**Tracing from the very first call**

For the earliest Claude API request in a PHP program to be traced, OpenTelemetry has to be ready ahead of it. That means `new Client()` from the Anthropic PHP SDK comes last in the setup code. Before it, the program builds a tracer provider, the OpenTelemetry object that spans are created through, and registers it globally. With the provider already held in `$tracerProvider`, registration is the `Sdk::builder()` chain that finishes with `buildAndRegisterGlobal()`.

```php
Sdk::builder()
    ->setTracerProvider($tracerProvider)
    ->setPropagator(TraceContextPropagator::getInstance())
    ->buildAndRegisterGlobal();

$client = new Client();
```